Daniel is a policy analyst gathering material on clean power. Fetching one page at a time isn't enough for him. His work calls for controlling a browser and collecting data over several steps, and he wonders whether his coding agent can be given a larger toolbox for it.

The Bright Data plugin for Claude Code gives access to 60+ MCP tools, which are tools that the agent can use once the plugin supplies them. The plugin's marketplace listing describes their purpose as advanced browser automation and data collection. They come alongside the plugin's skills for scraping, search, structured data feeds and scraper building. Daniel can call on them with a prompt like "Use Bright Data MCP to search and scrape results about renewable energy", which orchestrates the full suite of tools.